Spend by project, the Claude report for project tags (beta, Enterprise plans), shows amounts that may not match the organization's invoice. The figures are shown after the organization's discount and before credits, and recent numbers can change until about a week after month end. Usage covered by seats isn't counted at all, so a project used mostly on seats may show little or no spend.